**How to prepare Claude before asking for sales battlecards**

A battlecard is a quick-reference guide for selling against one competitor. Four preparations help Claude build cards that fit your business.

1. **Gather the background.** Claude needs details about your product, the competitor and your typical sales scenarios. These are what make a battlecard reflect real selling situations, so have them ready before you write the request.

2. **Connect your CRM.** Link a CRM such as HubSpot or Salesforce to Claude. With the connection in place, Claude can pull your closed-lost deals (the opportunities recorded as lost) automatically.

3. **Check Web Search.** Claude relies on Web Search to research competitor sites and reviews, so confirm that it is turned on. The exception is the new Claude experience, which has no web search toggle. There, Claude searches the web when doing so helps.

4. **Upload a brand sample if appearance matters.** This step is optional. If you want the battlecard in your company's colors and fonts, upload a screenshot of your website or sales materials for Claude to match.

Each step supplies something different. The background describes what you sell and how, the CRM holds the history of the deals you lost, Web Search adds outside information about the competitors, and the screenshot sets the look of the finished card.